Three small companies share a coworking floor, and each needs to reach the Anthropic site where a cloud account gets connected to an organization. That site is the Verification Portal, and they enter it in three ways.

The invoice-scanning shop has a regular Anthropic sign-in, so it goes straight to https://portal.anthropic.com.

The map-making studio signs in to the Claude Console through Google Cloud. People who reach the Console through AWS or Google Cloud use a different door: they open the Console's Grants or Programs page at https://platform.claude.com/settings/grants and click **Open Verification Portal**.

The drone-inspection firm has no Anthropic organization at all. It creates a free account in the portal and selects **Company or organization**.

Each team then checks the organization name at the bottom of the sidebar, because a linked account can't be moved to another organization by the team itself.